**400 error on memory store requests after adding a beta header everywhere**

*To be safe I made my code add `managed-agents-2026-04-01` to every Claude Managed Agents call. Sessions work, but `client.beta.memory_stores.*` calls now come back 400. Surely an extra header is harmless?*

On these endpoints it isn't. A memory store request that carries both `managed-agents-2026-04-01` and `agent-memory-2026-07-22` returns a 400 error. The Anthropic SDK already sets `agent-memory-2026-07-22` on memory store calls, so your blanket addition produces exactly that rejected pair.

Remove `managed-agents-2026-04-01` from the memory store calls. In the Managed Agents beta, the memory header replaces the main one on memory store endpoints, so those requests should carry only `agent-memory-2026-07-22`. Your session calls don't need the manual addition either, because the SDK sets the main header on `client.beta.sessions.*`.